Gideon, an analyst with the Admin role in a publisher's Claude Enterprise organization, hears from a friend at another company about a beta reporting tool among the usage analytics features. He cannot use it in his own account, and a coworker with the User role asks whether she could try it as well.

The features are smart reports and Smart Reports MCP (beta), part of usage analytics on Claude Enterprise plans. Only Owners and the Primary Owner can turn them on or off, so Gideon has to ask one of them first. Once they are turned on, Admins, Owners and the Primary Owner can use them, which includes Gideon. His coworker is left out either way, because the User role has no permission to use smart reports or Smart Reports MCP even when they are on.